**I'm new to administering Claude Desktop on 3P. What controls do I get over the local Microsoft 365 connector's tokens, labeled content, and tools?**

Three optional fields in the connector's `managedMcpServers` entry cover these areas.

* `continuousAccessEvaluation` takes `enabled` (the default) or `disabled`. It sets how long the connector's Microsoft Graph tokens live and how fast you can revoke them. It requires Claude Desktop 1.49585.0 or later, and earlier versions ignore it and request standard one-hour tokens.
* `sensitivityLabels` lists the Microsoft Purview sensitivity labels that the connector blocks.
* `toolPolicy` holds per-tool approval locks, and it works the same way as for any managed server.

None of the three is needed for a valid entry, which requires only `name`, `server`, `clientId`, and `tenantId`.